`sse_keepalive_ping_interval_seconds` is a LiteLLM proxy setting that avoids timeouts while Claude thinks for a long time. It goes under `litellm_settings` in the proxy's configuration file, with the value `15`. The setting addresses a problem with LiteLLM's OpenAI-format routes, such as `/chat/completions`, which drop the empty events that the Claude API sends to keep a stream open. It's one of three alternatives, and any one is enough. The other two are raising the client's timeout and sending requests through LiteLLM's `/v1/messages` route.